Elena, a platform engineer, hit `Ctrl+X Ctrl+K` twice to halt some background work in Claude Code, and afterward Claude no longer answered the comments she sent it on her status pages. Those pages are artifacts, live web pages her session published to claude.ai, where Claude Code v2.1.228 or later lets Claude reply to comments on its own.

Pressing `Ctrl+X Ctrl+K` twice within 3 seconds is the chord that stops every running background subagent, and it also stops Claude from replying on every artifact for the rest of the session. Asking Claude to resume replies doesn't undo this stop. When she wants only a temporary pause in replies, pressing Ctrl+C once at an idle, empty prompt fits better, since replies start again after her next message.